**Amazon Bedrock (Messages API): compaction model table**

Amazon Bedrock's Messages API carries on-demand compaction in beta (`compact-2026-09-04`). The feature has Claude summarize a conversation when a request includes the `compaction` parameter. Eleven models are supported there, and bedrock-runtime has a separate list.

| Family | Versions |
| --- | --- |
| Claude Fable | 5.1, 5 |
| Claude Mythos | 5.1, 5 |
| Claude Opus | 5.5, 5, 4.8, 4.7 |
| Claude Sonnet | 5.5, 5 |
| Claude Haiku | 5.5 |